**Q: The company I'm valuing has no credit rating. Can the dcf-model skill still work out what its borrowing costs?**

A: It can, because the credit rating is only one of three routes. The dcf-model skill, in the model-builder plugin of Anthropic's financial-services repository, has Claude determine the pre-tax cost of debt from the credit rating (if available), the current yield on the company's bonds, or interest expense divided by total debt from the financials. That pre-tax rate is then adjusted for tax:

```
After-Tax Cost of Debt = Pre-Tax Cost of Debt × (1 - Tax Rate)
```

The after-tax figure is the one that enters the weighted average cost of capital (WACC) in the discounted cash flow model.